Cancellation of a Claude Pro or Max plan does not cut off the plan right away. It takes effect at the end of the current billing period, and you can continue using the paid plan until that period ends. One timing condition applies: the cancellation has to be made at least 24 hours before the next billing date to avoid charges for the following period.